Requests from a screenwriting assistant succeed on the first-party Claude API, yet the copy deployed on Amazon Bedrock answers with a 400. The developer changed nothing but the platform.

Two request fields deserve a look, even though their features are generally available (GA) on the Claude API, Claude Platform on AWS, Bedrock, Google Cloud Vertex AI and Microsoft Foundry.

The first is top-level `cache_control`, which turns on automatic prompt caching. Bedrock's `bedrock-runtime` endpoint returns a 400 for it. The remedy is to drop the top-level field and use explicit cache breakpoints on that endpoint.

The second is `eager_input_streaming`, the field for fine-grained tool streaming. Anthropic's docs list it for all models on Bedrock, but older deployments have returned a 400 on it: Opus 4.5 and 4.6, Sonnet 4.0 and 4.5, and Haiku 4.5. If the assistant targets one of those, this field is a likely cause.